**Q: A colleague told me that Anthropic's clinical trial protocol skill always runs a round of follow-up questions after the intake, however thorough you were. True?**

Your colleague has it wrong. Step 2.6 of the Clinical Trial Initialization Skill, in the clinical-trial-protocol skill of anthropics/healthcare, makes these discovery questions optional. Claude is told to ask them only if the initial information is unclear, ambiguous or missing critical details needed for protocol development. The instruction is explicit about the opposite case: "Do NOT ask these questions if the user has already provided clear, complete information." A user who describes the device or drug clearly and completely at the start should therefore not face extra questions at that step.